**Q: The review crew's fix for one finding didn't hold up. I figure any new push makes it try again?**

Only some pushes do. In the pull request review crew from anthropics/claude-quickstarts, the patcher is the agent that writes fixes for proven bugs. A finding whose fix did not stand goes back to the patcher on a later push only when that finding's file changed since the last review. If your push touched other files and left that one alone, the patcher does not try again, and the crew's comment keeps what the patcher said before.